**A background job finishes right after a discarded reply**

A user asks a side question while an export runs through async tools on the Claude Messages API. Claude's response comes back empty, so the application keeps it out of `messages`, and then the export completes. The user's question is still the last message, and it holds no `tool_result` for the export call. The application puts the export's result into that message. The handling would be identical for a result whose `status` is `"running"`: when the message has nothing for the call, the new result is just added.